To report on comment periods, Claude needs to know which notices of proposed rulemaking (NPRMs) are being tracked, what status each has, and who owns the comment decision by default. In Anthropic's claude-for-legal repository, the regulatory-legal plugin keeps the NPRMs and their status in `~/.claude/plugins/config/claude-for-legal/regulatory-legal/comment-tracker.yaml`. The default owner is read from `~/.claude/plugins/config/claude-for-legal/regulatory-legal/CLAUDE.md`. Loading these two files is the context step of the plugin's `comments` skill, which tracks comment deadlines and logs decisions.